Among the tools of the Supabase connector, which lets users manage Supabase projects through Claude, five deal with the database: `list_tables`, `list_extensions`, `list_migrations`, `apply_migration` and `execute_sql`. The connector's Claude marketplace listing also names three further tools, which are `query_logs`, `get_issues` and `get_advisors`.